**I put a domain allowlist on web fetch for my Managed Agents agent. That handles web search as well, right?**

It needs its own. In Claude Managed Agents (beta), `allowed_domains` is set on each web tool, and the recommendation is an allowlist on both. The field is `allowedDomains` in Java and PHP and `AllowedDomains` in C# and Go.

The two lists answer different questions. On `web_fetch`, name only the sites that the agent needs. On `web_search`, name the sites that you want results from.

A firewall is no substitute if you run a self-hosted sandbox: the web tools run on Anthropic's servers, so your firewall does not limit them, and the domain lists are how you do.